**Reviewing a teammate's pull request that drops `guest_policy` from a Claude Tag Terraform resource "to tidy up". Harmless?**

Don't approve it before checking the stored value. In the Anthropic Terraform provider, `guest_policy` is one of five Claude Tag settings that an apply clears when `settings` omits them. The channel or workspace then inherits the setting, and the old value can't be recovered.

If the policy was `restrict`, clearing it can let Claude answer while a Slack guest is in the channel. To keep the restriction, leave `guest_policy` declared; the Terraform Registry shows its Terraform form, which differs from the API object. Claude Tag's API is in beta, for Claude Enterprise organizations only.